**Q: My tool only looks things up, so calling it twice changes nothing. Should I mark it as read-only, idempotent, or both? And can I give it a friendlier name?**

Mark it read-only. In the `ToolAnnotations` you pass to the TypeScript Agent SDK's `tool()`, `readOnlyHint: true` means the tool does not modify its environment, and the default is `false`. The `idempotentHint` field, also `false` by default, means when `true` that repeated calls with the same arguments have no additional effect. It is only meaningful when `readOnlyHint` is `false`, so it adds nothing to a lookup tool.

For the friendlier name, set `title`, a human-readable title that defaults to `undefined`:

```typescript
{ annotations: { title: "Order lookup", readOnlyHint: true } }
```

These fields are hints, and clients should not rely on them for security decisions.